One session with unreadable tags is enough to fail a whole request: the Claude Compliance API answers with a 503 error, and the right response is a retry with backoff. This applies when a Claude Enterprise organization lists its local sessions (those on users' machines), retrieves one, or fetches its messages, because all three calls include the session's labels. A successful response carries them in a form like `{"cost_code": "CC-4410"}`, matching the format used for chats, in the `tags` object.